**Troubleshooting: a Claude advisor pairing scores worse after effort was lowered**

*Setup.* The agent uses the advisor pattern on the Claude API: a cheaper executor model runs the loop and consults a frontier Claude model when it meets a hard decision. Along with the orchestrator, it is one of only two measured shapes in which two models can beat one.

*Observed.* After the effort setting was reduced to save money, the pairing's eval score fell beneath what the executor achieves with no advisor.

*Likely cause.* The consult rate collapsed. This rate is the share of tasks on which the executor asks for advice, and it is the fragile variable in the design. A reduction in effort can take a pairing from consulting on most tasks to consulting on almost none.

*What to check.*

- Compare the consult rate before and after the effort change.
- Look at what triggers a consult. Good gating needs a cheap signal. Leaving the executor to notice hard cases asks it for the same judgment that it lacks.
- Confirm that the capability gap between the two models is wide. The pattern pays only with a wide gap and an executor that really consults.
- See whether a single conversation is being passed between models. A mid-conversation switch cold-starts the prompt cache and loses earlier reasoning where the new model cannot read the old model's thinking blocks.

*Baselines to run.* Sweep effort on the executor alone and price the stronger model alone, both in cost per completed task. On Anthropic's coding benchmark, the flagship advisor pairing landed roughly on the executor model's own effort curve, so the advisor delivered about what extra effort delivered. If the pairing stays, validate it as an architecture change.